**`signature`: three things bound to a thinking block**

`signature` is the part of a Claude API `thinking` block that ties the reasoning to its origin. It records three items: the model that produced the block, the conversation record, and the previous thinking block. Preserved thinking relies on this when the block is sent back in a later request, since the API asks both whether the current model reads blocks from the producing model and whether the earlier conversation is unchanged.